`/permissions` is the name that Claude Code 1.0.7 gave to the command previously called `/allowed-tools`. Alongside the rename, version 1.0.7 of Anthropic's terminal coding tool migrated two settings, `allowedTools` and `ignorePatterns`, from `.claude.json` to `settings.json`. It also deprecated the `claude config` commands in favor of editing `settings.json`.